**Google Cloud user here, on the Anthropic managed setup. What URL and credentials do I need to delete an external key config?**

On Google Cloud (Anthropic managed), the Delete External Key request goes through `claude.googleapis.com`, and the Bearer token is a gcloud application-default access token:

```bash
curl https://claude.googleapis.com/v1/projects/$ANTHROPIC_GOOGLE_CLOUD_PROJECT/locations/global/claudeOrganization/invoke/v1/organizations/external_keys/$EXTERNAL_KEY_ID \
    -X DELETE \
    -H 'anthropic-version: 2026-10-21' \
    -H "Authorization: Bearer $(gcloud auth application-default print-access-token)"
```

The URL includes your project through `ANTHROPIC_GOOGLE_CLOUD_PROJECT`, uses the `global` location, and places the path `/v1/organizations/external_keys/$EXTERNAL_KEY_ID` after `claudeOrganization/invoke`. The `gcloud auth application-default print-access-token` command supplies the token inline. If a workspace still references the config, the deletion is rejected.